Fatima, an operations lead at a travel booking company, switched off trace delivery while her team rebuilt its collector. The rebuild is finished. She would like to try the connection before turning delivery back on, and she doesn't want the trial to alter any settings or recorded results.

The test call in the Claude API's beta Telemetry Destinations endpoints fits, because a disabled destination can be tested too:

```
POST /v1/organizations/telemetry_destinations/{destination_id}/test
```

A telemetry destination is an OpenTelemetry destination registered for an organization. Testing one leaves its configuration, its `state` and its `delivery_health` unchanged. Fatima's destination therefore stays disabled even if the test succeeds, and `delivery_health`, which holds the most recent delivery results, reads as it did before. Enabling the destination takes a separate update.